**Auto-updates in native Claude Code installations**

Auto-update keeps a native installation of Claude Code current in the background. Claude Code checks for updates on startup and periodically while it runs. Updates download and install in the background, and they take effect the next time you start Claude Code. You can configure the release channel to get updates immediately or on a delayed stable schedule, or you can disable auto-updates entirely.